`enabledMcpjsonServers` is the key Claude Code writes when you approve an individual server in its approval dialog for MCP (Model Context Protocol) servers defined in a project's `.mcp.json` file. Claude Code puts the key in `.claude/settings.local.json`, the local settings file. The key is an array of approved server names, and Claude Code connects those servers without asking.